# Questions administrators ask about the self-hosted Agent Proxy

Claude Code's self-hosted Agent Proxy is in public beta. Sessions on self-hosted runners use it to reach the hosts they're allowed to call.

**Can Claude Code do the setup with me?**
The Claude Code CLI can read the setup pages and help with each step. Enter the Agent Proxy key and any passwords personally, in your own terminal, and review each change before it runs. Your permission mode determines which commands run without asking.

**Where may the key and CAs live?**
Keep the Agent Proxy key only in the place the proxy reads it from. The certificate authorities (CAs) you create for the proxy are for its use alone, and runners trust them.

**How do I know the proxy itself is done?**
It runs by itself on its VM or pod, as a non-root account, and passes `doctor`. In a pod, the update-host line is the exception.

**What do runners need?**
They need the proxy's address, trust in its CAs, a non-root user, and outbound reach limited to what the egress rule allows. Identities available to sessions, such as the runners' cloud identity and Kubernetes service account, can't have any of the rights ruled out for protecting the proxy's VM and its disk.

**Will setup disturb running work?**
It will if the environment already has running runners. They're replaced once before the first key is issued and again at the switch to the egress rule, and each time their sessions are interrupted and unpushed work can be lost. In a new environment, start the runners after the proxy.

**IP allowlisting is on. What changes?**
Add the proxy's outbound address to the IP allowlist.